A car-rental booking bot still runs on a Claude Sonnet model older than 4.6, with thinking enabled and prompt caching set up correctly. Its prompts never change, yet whenever a customer types something like "actually, make it an SUV," much of the conversation stops being read from cache.

The model is the cause. On the Claude API, Sonnet models before 4.6, Opus models before 4.5 and Haiku models through Haiku 4.5 handle a regular user message, one that isn't a tool result, by stripping previously cached thinking blocks from context. Because caching is a prefix match, every message after the first stripped block falls out of cache.

Moving the bot to a model that preserves previous-turn thinking blocks by default removes the loss. Claude Sonnet 4.6 and later, Opus 4.5 and later, and Haiku 5.5 all do, and on them the customer's message leaves the messages cache valid.